Adaptive thinking is the thinking mode that Managed Agents uses on models newer than Claude 4.5. It is the recommended alternative to extended thinking, the deprecated setting that works from a manual token budget given in `budget_tokens`. An agent on one of these newer models therefore does not run against a manual thinking budget. Developers who want control over depth and cost set effort on the agent's model.